On Saturday morning the Access Transparency check of an aquarium-supply store fails, and the weekend developer's instinct is to delete the saved progress and start clean.

That would discard evidence. Exit status `1` from `axt-verify`, Anthropic's verifier for the transparency log (beta), is a verification failure, to be treated as a security finding and not as a transient error. Keep the state file and the output, and report the failure to your Anthropic account representative or Anthropic support (support.claude.com).

One pattern calls for a check first. If every new event fails because its inclusion proof does not reproduce the signed root hash, the installed release may not rebuild the log's newest leaf version, the format of its entries. Rule that out first; `axt-verify version` prints the release in use. If that is not the cause, report it.